Anthropic can be out of room for an External Storage at the time a Workspace is created with it. The people to reach in that situation are your Anthropic account team. The Claude API's beta Create Workspace call, whose storage settings are in `inference_data_privacy` (gated by the `efs-2026-10-01` beta header value), signals the shortage with status 400. In the response body, `error.details.error_code` reads `storage_capacity_reached`.